**Credentials inside a Claude Office add-in export**

A Claude Office add-in export, made with the scripts in Anthropic's `claude-for-msft-365-install` plugin, contains conversation text and the add-in's sign-in credentials, which sit in local storage. It also holds connector tokens in the `claude-mcp-gateways` database, which is its own folder on macOS and sits inside the `.indexeddb.leveldb` folder on Windows. Deleting the local storage folder therefore does not remove every credential. On Windows, `Local Storage` is the whole profile's store and can include other add-ins' and sites' credentials. A rebuilt machine signs in again regardless.